The Guests setting in Claude Tag admin settings appears on the Add channel and Add workspace forms, where it was added in the Claude Code 2.1.274 release of September 17, 2026. It lets owners make their choice up front, from four options: Inherit, Allow, Channel only or Restrict.